A tutoring-software company is setting aside one Claude Platform workspace for a single university customer. The developer expects a checkbox in the Claude Console that dedicates the workspace to that customer, but it isn't there. The company hasn't yet created a record for any customer.

The checkbox is **Use this workspace exclusively for one of your customers**, which matters to platforms offering Enterprise Frontier Safeguards (EFS). It needs at least one user profile, so the developer should create the university's user profile first and then look again. If the checkbox is still missing, the Anthropic account team is the place to ask.

Creating the profile can hit its own snag. If the **Add user profile** control is missing from the Console, the developer creates the user profile with the API.